**Q: I already have a Go struct describing my tool's arguments, and writing the same thing again as JSON schema for Claude feels silly. Can the SDK derive it?**

It can. In the Anthropic Go SDK, `toolrunner.NewBetaToolFromJSONSchema` is the easiest and recommended way to define a `BetaTool`. Pass a name, a description and a handler, and the schema is generated from the handler's input struct using `jsonschema` tags. The call returns the tool and an error.

```go
type GetWeatherInput struct {
	City  string `json:"city" jsonschema:"required,description=The city name"`
	Units string `json:"units,omitempty" jsonschema:"enum=celsius,enum=fahrenheit,description=Temperature units"`
}

weatherTool, err := toolrunner.NewBetaToolFromJSONSchema(
	"get_weather",
	"Get current weather for a city",
	func(ctx context.Context, input GetWeatherInput) (anthropic.BetaToolResultBlockParamContentUnion, error) {
		return anthropic.BetaToolResultBlockParamContentUnion{
			OfText: &anthropic.BetaTextBlockParam{
				Text: fmt.Sprintf("Weather in %s: 72°F, sunny", input.City),
			},
		}, nil
	},
)
```

Here the tags mark `City` as required and give `Units` the enum values `celsius` and `fahrenheit`.